**How do I call the Claude API endpoint that reports plugin usage for my organization? I just want one working request.**

Send a `GET` to the Get Plugin Usage endpoint, `/v1/organizations/analytics/plugins`:

```bash
curl https://api.anthropic.com/v1/organizations/analytics/plugins \
    -H 'anthropic-version: 2026-10-21' \
    -H "Authorization: Bearer $ANTHROPIC_API_KEY"
```

Your API key travels in the `Authorization` header as a bearer token, and that key must have the `read:analytics` scope. The `anthropic-version` header, set to `2026-10-21` in this request, is optional on this endpoint. The call returns per-plugin install and invocation usage across Claude Code, Cowork, and Chat and Cowork unified (Cowork's features inside claude.ai chat).